On Monday, Claude wouldn't start new sessions in any `qa-*` channel. Over the weekend a colleague of Oksana Tanaka's had restricted the testing runners to a small group of engineers.

Those channels get their self-hosted environment from a Claude Tag channel rule, which matches channels by name pattern. When a rule's environment is later limited to some members, or deleted, new sessions can't start in the channels that use it. The rule's page displays a warning when this happens.

An Owner of the Claude organization fixes it from that page, reached through the **Channels** tab under **Claude's access** at `claude.ai/admin-settings/claude-tag`. In **Environment**, Oksana either chooses another self-hosted environment that is open to every member or chooses **Inherit**, which stops the rule from using the broken one.